**Worked example: the context cost of a large set of Agent Skills**

Agent Skills are folders of domain expertise that an agent loads on demand. They can hold extensive information, so they rely on progressive disclosure, which means revealing content in stages to protect the context window and keep skills composable. Anthropic gives approximate costs for three levels:

| Level | Loads | Approximate token cost |
|---|---|---|
| Metadata | At startup | About 100 tokens per skill |
| Instructions | When the skill is triggered | Under 5k tokens |
| Resources and code | As needed | None until accessed |

Suppose an agent is equipped with 200 skills.

**Startup.** Each skill has one required file, SKILL.md, made of YAML frontmatter followed by Markdown instructions. Only the two required frontmatter fields, name and description, are shown to the model at this point. At about 100 tokens each, 200 skills come to roughly 20,000 tokens.

**A request arrives.** The agent matches the request against the descriptions, which is why each one must say what its skill does and when to use it. A description has to be non-empty, contain no XML tags and stay within 1,024 characters.

**One skill triggers.** If Claude determines that a skill is needed, it reads that skill's full SKILL.md. The body adds under 5k tokens, bringing the total to less than about 25,000. The other 199 skills remain at the metadata level.

**More detail is needed.** Supporting documentation in a `references/` directory is loaded only on demand. Reference files, scripts and templates cost nothing until accessed, and a script returns only its output.

Anthropic says this three-tier design lets an agent carry hundreds of skills without overwhelming its context window.